**Merging search results by position instead of score**

A text chunk that comes first in a vector search and second in a BM25 search has two ranks, 1 and 2, that can be used together even though the two methods score results in different ways. Merging on those positions sidesteps the problem that cosine similarity scores and BM25 relevance scores cannot be combined directly. For developers building hybrid retrieval-augmented generation (RAG) with Claude on Google Cloud's Vertex AI, the Claude Academy course teaches this rank-based method under the name Reciprocal Rank Fusion (RRF).